An operations analyst gets a message from a trader asking whether an order from yesterday was filled. The desk trades several kinds of instruments through Clear Street, including event contracts and digital assets, so she wants one way to check any of them.

With the Clear Street Studio connector for Claude, she can look up positions, orders and executions, and according to the marketplace listing this includes event contracts and digital asset orders. She asks in ordinary words, along the lines of the listing's example "Show me yesterday's filled orders in account ABC123." The lookup stops at reading: the listing describes the connector as read-only, so it can't place orders or change accounts. She must sign in with a Clear Street Studio login that has AI connector access enabled, and she sees only what her Studio permissions allow.